A wedding-catering planner works as a small team of assistants: one talks to the couple, and others cost the menu and schedule staff. The developer fixed the menu helper to US processing months ago and would like to leave the rest as they are.

Claude Managed Agents (beta) doesn't permit that mix. Delegation is configured in the lead agent's `multiagent` field, where `subagents` and `workflows` each have a `predefined_agents` list. The rule covers the lead agent and every agent named in those lists: either all of them pin the same `inference_geo`, or none of them has a pin. One pinned helper among unpinned agents breaks the rule, and so does `"us"` on one agent with `"global"` on another.

The developer can add `"inference_geo": "us"` to every agent's `model` object. Alternatively, she can clear the menu helper's pin by updating its `model` without `inference_geo`.